A data engineer approves Claude Code's shell commands from her phone. She worries that a very long command will be cut off and hide whatever comes last.

Her chat bridge is a Claude Code channel, an MCP server that relays tool-approval prompts (research preview; Team and Enterprise organizations must enable channels). On Claude Code v2.1.211 or later, `description` and `input_preview` are relayed whole up to 3,500 code points. A longer value arrives as its start and its end around a counted `⋯ N code points elided ⋯` marker, so the end of a long command still reaches her. For `input_preview`, which holds the tool's arguments, the limit applies to each top-level field separately and the JSON's own structural quotes are kept. A long file content in a `Write` call therefore doesn't shorten the file path.